**Meeting agenda of the client-review skill**

In its Talking Points step, the `client-review` skill from the meeting-prep-agent plugin in Anthropic's anthropics/financial-services repository has Claude generate a meeting agenda with five timed parts:

1. Market overview (2-3 min)
2. Portfolio performance (5 min)
3. Allocation review (5 min)
4. Planning updates (5-10 min)
5. Action items (5 min)

Planning updates is the only part that can run longer than 5 minutes.